The `capabilities:` argument of `ClaudeModel` tells Claude for Foundation Models, a beta Swift package, what a model accepts when its ID has no compiled-in constant. Constants such as `.sonnet5` come with the correct capabilities and need nothing extra. For any other ID you write the declaration yourself, because the package intentionally offers no shorthand that guesses. Here an illustrative ID is declared as refusing sampling parameters and accepting two effort levels, with `auth` holding the credential:

```swift
let model = ClaudeModel(
  id: "claude-experimental-x",
  capabilities: .init(samplingParams: false, effortLevels: [.low, .high])
)
ClaudeLanguageModel(name: model, auth: auth)
```